Tally marks in a shared chat thread are how a robotics startup measures whether its firmware team has taken to Claude Code. Engineers forget to reply, and the head of engineering no longer trusts the count. She asks a developer to collect the picture with a program.

The Analytics APIs fit, since Claude Code use is one of the two subjects they report on. The other subject is how people use Claude in Claude Enterprise, the kind of organization for using Claude apps such as claude.ai. The firmware question falls under the first subject. A later question about the sales team's use of claude.ai in Claude Enterprise would fall under the second.

The developer starts by getting a credential. Admin API keys and tokens are what a program uses to manage a Claude organization. With one in hand, the program calls the Analytics APIs for its Claude Code report.